**I asked `claude-opus-5-6` to list my Python files with the bash tool on, and got `stop_reason: "tool_use"` with no file names. Did the call fail?**

The call succeeded, and it's your application's turn to act. On the Claude API, `stop_reason: "tool_use"` together with a `tool_use` block whose `name` is `bash` means that Claude wants a shell command run. The block might look like this:

```json
{
  "type": "tool_use",
  "id": "toolu_01A09q90qw90lq917835lq9",
  "name": "bash",
  "input": {
    "command": "ls *.py"
  }
}
```

Read the command from `input.command`, which is `ls *.py` here, execute it in your bash session, and send the output back as a `tool_result`. The file names reach Claude only through that result.